**Image in, JSON out: which models need a closer look?**

*Pipeline: complicated charts go in, JSON comes out. Any model-specific prompting differences?*

Yes, Anthropic's prompting guides list them for three Claude models. Claude Sonnet 5.5 appears on both sides: compared with Claude Sonnet 5, it differs in JSON output on reasoning tasks and in complex visual inputs. Claude Haiku 5.5 differs from Claude Haiku 4.5 in JSON output with your own tools. Claude Opus 5.5 differs from Claude Opus 5 in tools for complex visual inputs.

Note the conditions attached to each entry. The Claude Sonnet 5.5 JSON topic concerns reasoning tasks, whereas the Claude Haiku 5.5 one concerns requests that use your own tools. Read the guide for whichever model runs the pipeline before you edit its prompt.